**Q: Migrating to `computer_toolset_20260801`. My old computer tool entry has `defer_loading` at the top level. Keep it there?**

Move it. With the toolset version of Claude's computer use tool, `defer_loading` isn't supported on the `tools` entry itself. It goes inside `configs`, the object that holds settings keyed by member name. Members are the toolset's individual actions, such as `screenshot`, `left_click`, `type` and `zoom`.

The value has to be consistent: set the same `defer_loading` value on every member that's enabled, not on just a few of them. This step applies to upgrades from both `computer_20251124` and `computer_20250124`, and it belongs in the same update as your other migration changes.